Forecast blurbs in a sailing weather app are produced by Claude through Microsoft Foundry. A new teammate reads the request code, sees only wind data and a prompt, and concludes that Anthropic learns nothing about which Azure account made the call.

Reading the code doesn't show everything that Anthropic receives. With each Foundry call, Microsoft supplies Anthropic with identifiers for the customer's Azure account. Among them are the tenant, the subscription, and the Foundry resource that the call went to.

This holds for every call to Claude through Foundry, under both hosting options, Hosted on Azure and Hosted on Anthropic. When the team describes the app's data flow, it should list these account identifiers as information that reaches Anthropic from Microsoft. Anthropic's data use terms apply to the calls, and Microsoft's terms also apply to the use of Foundry.